Canary Data, an investment analysis plugin on the Claude marketplace, names a single entry under the "Tools" heading of its listing: `new_accounting_issue`. No other tool appears there. The plugin as a whole is described as a way to generate investment ideas and analyze publicly traded businesses within Claude using proprietary Canary datasets.